**Q: I coordinate volunteers for a small nonprofit and our paperwork is a mess. Is there a worked example of using Claude for this kind of thing?**

Yes. Claude Academy has a use case called "Create a volunteer management system." It is listed under Operations, takes about 15 minutes, and is done in Claude. In it, a nonprofit asks Claude to produce the documentation that a volunteer program runs on: role descriptions, onboarding processes, communication templates and tracking tools. These materials are meant to professionalize volunteer management and help the program scale. The example organization provides tutoring and reading programs to elementary students in underserved communities, and the walkthrough covers describing the task, giving Claude context, seeing what Claude creates and refining it with follow-up prompts.